**Questions and answers on HTTP code and exemptions in anthropic-sdk-go reviews**

The answers come from "This repository's own rules", the part of `REVIEW.md` in the Anthropic SDK for Go repository that governs hand-written code.

*Why must middleware set more than `req.Body`?*
Replacing `req.Body` without also setting `GetBody` and `ContentLength` is an Important finding. A missing `GetBody` leaves later middleware and `net/http` unable to resend the body on a retry or redirect. A stale `ContentLength` makes `net/http` fail the request.

*What about response bodies?*
Middleware is reported if it reads an entire `res.Body` up front without closing it and putting back a readable copy.

*Is middleware that reads every request a problem?*
Not when it is platform translation or request signing middleware, which reviewers are told not to report.

*Can SDK code assert the type of `http.DefaultTransport`?*
It should use the `, ok` form. Callers can replace `http.DefaultTransport`, and a single-value assertion `x.(T)` on any interface value whose concrete type the SDK doesn't control is Important.

*Does `panic(err)` get reported?*
On a failed call in `examples/`, it does not.

*Which other patterns are exempt?*
Three remain. An exported `Reset…ForTest` hook is left alone because its name says it is for tests. Unknown keys dropped by a caller's own `json.Unmarshal` into a param type are not reported. Neither is a `context.Context` field on a type whose `Next` takes no context, with `WorkPoller` as the named example.